**Clear Street in the Claude marketplace**

Clear Street is a plugin that appears in the Claude marketplace at claude.com/marketplace/plugins/clearstreet. Its listing states the purpose in a single line, "Research and Analyze Stocks and Options," and offers an "Add to Claude" link.

In its description, the listing calls the integration Clear Street MCP and says it reaches two kinds of information. The first is the user's own Clear Street account: balances, positions, orders, trades and portfolio history are the examples it gives. The second lies outside the account and consists of real-time market data and finance news.

The listing then names four uses for this information. A user can research opportunities, analyze how a portfolio has performed, assess risk scenarios, and evaluate sophisticated trading opportunities and hedging strategies. These are the listing's own claims about what Clear Street MCP is for.

The plugin's capabilities come as tools, each with its own name. Six of them concern the user's account:

- `list_accounts`
- `get_account_balances`
- `get_account_positions`
- `get_orders`
- `get_order_by_id`
- `get_portfolio_history`

Several of these names line up with the account information in the description. Balances correspond to `get_account_balances`, positions to `get_account_positions`, and portfolio history to `get_portfolio_history`. Orders have two tools, `get_orders` and `get_order_by_id`, while `list_accounts` is the one tool in the group whose name does not begin with "get".